**Q: Draft protocol from the anthropics/healthcare Clinical Trial Protocol skill is done. What has to happen before the study?**

The README of the Clinical Trial Protocol skill lists five things as required before proceeding with a clinical study:

1. Biostatistician review and sample size validation.
2. An FDA Pre-Submission meeting, which is a Q-Submission for devices and a Pre-IND meeting for drugs.
3. IRB review and approval.
4. Engagement of a clinical expert and regulatory consultant.
5. Legal review of the protocol and informed consent.

A generated protocol is preliminary and does not constitute official FDA or IRB determination or approval. The README adds that it is no substitute for the biostatistician review, the FDA meeting or the legal review.